Caching a Claude conversation from Python without marking any message block takes one extra keyword argument on the Messages API call: `cache_control={"type": "ephemeral"}`. Passed at the top level, it switches on automatic prompt caching, which is offered everywhere except Amazon Bedrock (`bedrock-runtime`). The final line below dumps `response.usage` for inspection.

```python
client = anthropic.Anthropic()

response = client.messages.create(
    model="claude-opus-5-6",
    max_tokens=1024,
    cache_control={"type": "ephemeral"},
    system="You are a helpful assistant.",
    messages=[
        {"role": "user", "content": "My name is Alex."},
        {"role": "assistant", "content": "Nice to meet you, Alex!"},
        {"role": "user", "content": "What is my name?"},
    ],
)
print(response.usage.model_dump_json())
```